Fast mode limits in the Claude Rate Limits API come as two extra limiter types for groups whose `group.type` is `model_group`. The type `fast_itpmca` stands for input tokens per minute, cache-aware, and `fast_otpm` stands for output tokens per minute. The Set Workspace Rate Limits endpoint accepts them on one condition: the organization or workspace list endpoints must show those limits for your organization. The Python SDK call below needs Admin API credentials, and setting workspace limits isn't available on Claude Platform on AWS.

```python
import anthropic

client = anthropic.Anthropic()

client.organization.workspaces.rate_limits.update(
    "rlt_01NwFawrTvAijwqn8AjKVBPS",
    workspace_id="wrkspc_01JwQvzr7rXLA5AGx3HKfFUJ",
    limits=[{"type": "fast_otpm", "value": 50000}],
)
```